**The 1,536-character cap in the Claude Code skill listing**

Claude Code cuts a skill's text in the skill listing at 1,536 characters, which keeps context usage down. Two frontmatter fields of `SKILL.md` count toward that total. The first is `description`, which says what the skill does. The second holds trigger phrases, example requests and similar hints about when Claude should invoke the skill, and its name is `when_to_use`, written with underscores, unlike the hyphenated names of other multi-word fields. Its text is added after `description`. Authors should lead with the most important use case.

```yaml
---
description: Deploy the application to production
when_to_use: The user says "ship it" or "release this build"
---
```